**Comparison: why three companies said they chose Claude 2 on Amazon Bedrock**

When Anthropic announced on August 23, 2023 that Claude 2 was available on Amazon Bedrock, it quoted an executive from each of three example customers: LexisNexis Legal & Professional, Lonely Planet and Ricoh USA. Their stated reasons differed.

| Company | Speaker | Stated reasons |
|---|---|---|
| LexisNexis Legal & Professional | Jeff Reihl, Executive Vice President & Chief Technology Officer | Legal use cases require high-quality technical analysis, long context windows for processing detailed documents, and fast outputs; it is important to work with partners that deliver data security and best-in-class training of large language models |
| Lonely Planet | Chris Whyde, Senior Vice President of Engineering and Data Science | A scalable, reliable and secure way to integrate generative AI, so customers can more easily reach its travel content when and how they want |
| Ricoh USA | Ashok Shenoy, Vice President of Portfolio Development | Claude 2's proficiency in generating high-quality training datasets, and its adherence to stringent standards including HIPAA and SOC II |

Security appears in all three statements. Reihl spoke of data security from partners, Whyde of a secure integration, and Shenoy of wanting a model that could produce training data "while preserving data integrity and customer security."

The goals beyond security diverged. LexisNexis focused on analyzing detailed legal documents, and Reihl called Claude 2 on Amazon Bedrock "an important part of our AI strategy." Lonely Planet focused on customer access to its content, and Ricoh USA on producing datasets. Each reason is the executive's own account of the decision.